A data engineer named Tunde sketches an extension for Claude Code on a whiteboard: a few commands, a helper agent, some automatic checks and a link to his warehouse. He wonders whether one resource explains each of those pieces.

The plugin-dev toolkit, Anthropic's Plugin Development Toolkit in the `claude-plugins-official` repository, provides seven specialized skills for building Claude Code plugins, each focused on one part of the work:

1. `hook-development`
2. `mcp-integration`
3. `plugin-structure`
4. `plugin-settings`
5. `command-development`
6. `agent-development`
7. `skill-development`

Tunde's automatic checks map to hook-development, which covers the hooks API and event-driven automation. His warehouse link maps to mcp-integration, which covers Model Context Protocol servers. The commands and the agent belong to command-development and agent-development, and plugin-structure handles organization and manifest configuration for the whole plugin.